Step 2 of the Decision & Notification subskill, part of Anthropic's Prior Authorization Review Skill, is titled "Confirm or Override Recommendation." Claude is told to show the reviewer an assessment summary with six items: the recommendation (APPROVE/DENY/PEND), the confidence percentage, the policy ID and title, the count of criteria met, the count of documentation gaps, and the rationale. It then asks, "Accept this recommendation as the final decision? (Yes/No/Override)". Yes proceeds with the recommendation, No exits and returns to the menu, and Override changes the recommendation.